stderr is where Anthropic's `ant` CLI, from version 2.17.0, writes the error message of a failed Claude API request. The method, URL and status go to the same stream. Versions earlier than 2.17.0 sent the message to stdout, apart from those three details. A failing call such as this one, against Claude Managed Agents (beta), therefore puts its message on a different stream depending on the installed version:

```sh
ant beta:agents retrieve --agent-id bogus --transform-error error.message -r
```